A listener method whose signature differs from the declaration in the SDK header is one thing to rule out when a Zoom Meeting SDK for Windows project reports `C2259: cannot instantiate abstract class`. The Zoom plugin in Anthropic's knowledge-work-plugins repository lists two checks for it. One is to compare the signatures with the SDK headers until they agree exactly, and the other is to catch such mismatches by marking the event interface methods with the C++ keyword `override`.